Comparing how many people use Claude Code on each surface means counting unique `user.account_uuid` values grouped by `app.entrypoint`, using `claude_code.user_prompt` events or, when only metrics are exported, the `claude_code.token.usage` metric. The count has blind spots, since the UUID is missing when a session has no Claude account and doesn't identify individuals in Claude Tag channel sessions. To get `app.entrypoint` onto the OpenTelemetry metrics and events in the first place, set this environment variable:

```bash
export OTEL_METRICS_INCLUDE_ENTRYPOINT=true
```